Should-trigger eval queries, the test prompts on which an Agent Skill is expected to activate, should differ in complexity. The set includes single-step tasks alongside multi-step workflows. Having both kinds tests whether the agent can discern that the skill is relevant when the task it addresses is buried in a larger chain of work.